The director of a regional theater has asked her web coordinator to "look into how people use the ticket site," with no further guidance. The coordinator does not know where the review should begin, what would count as proof or how to tell whether it succeeded. A planning step comes first, and Automations.app's Microsoft Clarity Skills plugin for Claude includes one: the clarity-audit-brief skill.

The marketplace listing gives this skill three jobs. It scopes a Clarity website behavior audit, it defines evidence and success metrics, and it produces a focused evidence collection plan. Each job matches one of the coordinator's open questions. The scope sets what the audit covers, the definitions settle what counts as evidence and as success, and the plan lays out the evidence to collect from the ticket site.